**Endpoints that need your operator service account**

Not every Claude API endpoint accepts the access token of a linked customer. Message Batches is an example. For such endpoints, an app that uses Claude Platform linked billing (beta) authenticates as its operator service account, the service account that operates its OAuth app. Sending the customer's token there anyway gets a refusal with HTTP status 403, the type `permission_error` and no error code.